# Glossary: source and location types in the Anthropic C# SDK

Two families of type names appear when C# code sends images or citable material to the Claude API. *Source* types describe input in a request. *Location* types arrive in the response and say where a cited passage was found.

**`CitationCharLocation`.** The citation type for plain text documents. It holds the quoted passage in `CitedText` and gives its position in characters through `StartCharIndex` and `EndCharIndex`.

**`CitationPageLocation`.** The citation type for PDFs. Besides `CitedText`, it has `StartPageNumber` and `EndPageNumber`.

**`CitationsConfigParam`.** The switch that makes a document citable. Assign `Citations = new CitationsConfigParam { Enabled = true }` on a `DocumentBlockParam`. The choice is made document by document, so a message with two documents sets it on each one that Claude should cite.

**`CitationsSearchResultLocation`.** The citation type for `search_result` blocks. Its name starts with the plural `Citations`, unlike the character and page types above. It exposes `CitedText` and `Source`.

**`FileImageSource`.** One of three types allowed as the `Source` of an `ImageBlockParam`. It refers to an image in the Files API by that file's id. The alternatives are `Base64ImageSource` and `UrlImageSource`.

**`UrlImageSource`.** An image source that names a web address in its `Url` property, for example `new ImageBlockParam { Source = new UrlImageSource { Url = "https://example.com/chart.jpg" } }`.

A location is reached by matching on the `.Value` of a citation from a response text block:

```csharp
switch (citation.Value)
{
    case CitationCharLocation c:
        Console.WriteLine($"characters {c.StartCharIndex} to {c.EndCharIndex}: {c.CitedText}");
        break;
    case CitationPageLocation p:
        Console.WriteLine($"pages {p.StartPageNumber} to {p.EndPageNumber}: {p.CitedText}");
        break;
    case CitationsSearchResultLocation s:
        Console.WriteLine($"from {s.Source}: {s.CitedText}");
        break;
}
```